The cowork-plugin-customizer skill in Anthropic's knowledge-work-plugins repository ends its edits by having Claude package the plugin as a `.plugin` file for the user. Once all customizations are applied, the plugin directory is zipped, with `setup/` excluded because that folder is no longer needed:

```bash
cd /path/to/plugin && zip -r /tmp/plugin-name.plugin . -x "setup/*" && cp /tmp/plugin-name.plugin /path/to/outputs/plugin-name.plugin
```

The command builds the archive in `/tmp/` and copies it to the outputs folder.